**Q: Our Claude whiteboard has grown into a mess, and I suspect we skipped something in the middle of the process. Can Claude help once the board already exists?**

Yes, with both problems. In Claude Whiteboards (in beta), you can ask Claude to reorganize what's already there. It can regroup the board by theme or turn it into a timeline.

For the suspected gap, ask Claude what's missing between two steps. It puts its suggestions on the board itself, and they are there for you to check. If your board jumps from "finish design" to "launch," for instance, ask what belongs between those two steps and then review what Claude adds.